**An audit of the eval I wrote for our Claude API feature came back with a list of flags, and I made some of those choices on purpose. Must I change them all?**

No. Eval audit findings are best treated as observations and suggestions rather than verdicts. The checks themselves are written as direct instructions, but the report that reaches a human is meant to be softer, for a specific reason: the eval's author almost always has context that justifies choices an outsider would flag. If a flagged choice was deliberate, explain the reason to the auditor. Weigh the remaining items seriously, since an unsound eval can produce confident-looking numbers that point to the wrong model, prompt or configuration.